**Q: If I put an API key on a Claude Code cloud environment, does it only work for sessions I start? And how does Claude know when to send it?**

The key isn't limited to your sessions. A network secret, an API key or token stored on an Anthropic-hosted cloud environment, applies to that environment's sessions no matter who started them.

Sending it is the job of Anthropic's agent proxy, which compares each request's host with the hosts listed on the secret and attaches the key when they match. A secret listed for `api.example.com` goes out with requests to that host. Some requests never get a secret, including those to GitHub and `api.anthropic.com`. Sessions can read the key if the API repeats it in a response, so save a narrowly scoped one.